Claude Managed Agents (beta) is organized around four core concepts: agent, environment, session and events. The agent holds the model, system prompt, tools, MCP servers and skills. The environment configures where sessions run. A session is a running agent instance, and events are the messages passed between the application and the agent. The basic workflow has four steps: create an agent, set up an environment, start a session, and stream the agent's responses.